**Memory stores in Claude Managed Agents**

A memory store in Claude Managed Agents, Anthropic's hosted agent harness, is a workspace-scoped collection of text documents that survives across sessions, according to the `cma-primitives.md` inventory in Anthropic's launch-your-agent repository. A session that has no store starts fresh. Creating a store takes a `name` and a `description`, and the description is shown to the agent. The store receives an ID with the prefix `memstore_…`. Initial content goes in through `memories.create`, which takes a `path` and the `content` to save there.